The Binder Gauntlet back-tests page lists the sequences needed to repeat its control back-test on a new target: the target's natural partner from a deposited complex, any public engineered binder, known binders in whatever formats exist, a shuffled sequence, two or three unrelated folded proteins of similar size, and same-format binders of other targets to act as decoys. Antibodies are made single-chain in the same way the page did it and are labelled as the user's own construction.